**We just made an empty plugin marketplace in claude.ai and my pipeline needs its ID to upload into it. No plugin references it yet, so I assume I can't look it up?**

You can. The Claude Enterprise Plugins API lists marketplaces directly with `GET /v1/organizations/plugin_marketplaces` (scope `read:plugins`), and that listing gives you a marketplace's ID before it holds a single plugin. Use the ID to upload into the marketplace or to filter the plugin list by it.

One entry follows a different rule. The library marketplace shows up in the list only after something has first been created in it, whether in claude.ai or through the Plugins API. If it is missing from your results, nothing has been created there yet.